**The life of a Claude Code request, step by step**

Lydia Hallie's article "Choosing a Claude model and effort level in Claude Code," published on claude.com on July 7, 2026, traces what happens between pressing enter and seeing a reply.

1. **Assembly.** Claude Code gathers the user's message, the system prompt, tool definitions, the user's CLAUDE.md, the conversation history and any files in context. Everything goes to the API as one request.
2. **Tokenization.** The server's first action is to split the text into pieces, called tokens, and map each one to an integer from a fixed vocabulary the model was trained with. In the article's illustrative IDs, `const` might map to 1978 and `await` to 4293. The model receives an array of integers and never sees plain text.
3. **Prediction.** The array runs through the model's weights, also called parameters: billions of numbers organized into large matrices. A long chain of matrix multiplications ends in a probability for every token in the vocabulary, and the model picks from the top. After `const x = await`, a well-trained model rates `fetch` as very likely and `banana` as near zero.
4. **Repetition.** The chosen token is appended to the sequence and the whole computation runs again. A 200-token response takes 200 separate passes through the weights, and this loop accounts for most of the wait time and output cost.

The model setting in Claude Code acts on steps 3 and 4. It determines which set of frozen weights handles the request and what each output token costs. It does not determine how many times the loop runs, since the token count for one prompt can vary a lot with how much work Claude decides to do.